The "As of" line sits directly under the title of the drug competitive map produced by the asset-comps skill in Anthropic's anthropics/life-sciences repository. It gives the `researched_on` date from findings.json and describes the map's status. The template reads:

```markdown
**As of**: [`researched_on` from findings.json]. A research aid built from the cited sources. It isn't investment, medical or regulatory advice. [If the indication was assumed and not given, say so here.]
```

When the indication was an assumption rather than something supplied, the map discloses that in this same line.